**Testing citations with content you control**

Before wiring up a retrieval tool, a developer may want to see how Claude cites a fixed set of passages. Known content makes that check easy: write the passages by hand, give each a source and title, enable citations, and send them with a question in one user message. In the Claude Messages API these are top-level `search_result` blocks. The same method serves production cases in which results were fetched beforehand or several results are processed together. It is unavailable in Managed Agents, where `user.message` events cannot carry search results.